When sessions, users or key events fall in Google Analytics 4 (GA4), the decline may be real or the tracking may be broken. Telling these apart, finding the exact start day, locating the channels, devices, countries and landing pages that carry the drop, and looking at consent and tag changes are the work of one Claude skill. It is called ga4-traffic-drop-diagnosis and is included in Google Analytics Skills by PaidSync.ai.